**Q: A shared `CLAUDE.md` that my user wouldn't want Claude to trust just changed. I know its text must arrive in a `tool_result`, but Claude didn't call a tool. How do I deliver it?**

The Claude API gives you two routes, and both work for the first load as well as later changes.

The first is to tell Claude to read the file with a tool, leaving the file's text out of that instruction.

The second is to write the tool call yourself. After the next user message, append two messages: an `assistant` message containing a `tool_use` block, followed by a `user` message with a `tool_result` block that carries the file's text.

Either way, the untrusted content appears only as a tool result, which is the placement recommended because of indirect prompt injection.